**Telling what was checked from what was not**

Dele goes on call next week. The team's setup shows the paging tool as connected, and he wants to know whether anyone confirmed that it can wake someone up or only that it can be read.

In Anthropic's On-Call Kit (anthropics/oncall-kit), the place to look is the Probe result column of `STACK.md`, the file that binds capabilities to tool connections. That column records what `oncall-setup` verified for each binding and also what it did not test. The template's placeholder examples show the style. For `pager`, the example reads "✅ read last 5 incidents; NOT tested: creating pages". For `flags`, it reads "✅ read flag states + change history; NOT tested: writes (none permitted)".

If Dele's generated file resembles the `pager` example, reading incidents was verified and creating pages was left untested.